The ClinicalTrials.gov connector, which gives Claude access to the NIH/NLM trial registry, can be used in Claude Code after it has been connected in Claude. Sign in to Claude Code with the same Claude account, switching accounts if necessary with this command, and then restart Claude Code:

```
/login
```

Next, confirm that the connector appears in the claude.ai section of the list produced by:

```
/mcp
```

If it isn't shown, select Show unused connectors at the end of that section.